Keeping a federation rule's configuration hidden from probing callers is the reason Anthropic gives no detail when it turns down a JWT in Workload Identity Federation. Someone who received one error for a wrong subject and another for a wrong issuer could learn the rule's settings by trial. So the token exchange at `POST /v1/oauth/token` answers all such denials alike: a `401` `authentication_error` whose message is fixed as `Authentication failed`.